**Q: Which Compliance API endpoint gives me Claude in Chrome conversations?**

**A:** No single endpoint does. Claude in Chrome, the browser extension for talking to Claude in a side panel, produces three kinds of conversation. An organization can have more than one kind, so export all three.

* **Local sessions** ran on the user's machine, in the classic side panel or from a scheduled shortcut (a saved prompt that runs on a schedule). The local session endpoints (`/v1/compliance/apps/sessions/local`) return them with `product_surface` set to `claude_in_chrome`.
* **Remote sessions** ran in the side panel as Cowork sessions in the cloud. The remote session endpoints return them with `product_surface` set to `cowork_remote`.
* **Chats** ran in the side panel in the unified Claude experience. The chat endpoints return them.

The session endpoints are for Claude Enterprise organizations only.